# Test plan: negative cases for per-message effort

These tests confirm that a client reports failures of per-message effort clearly. The feature is a Claude API beta in which a `system` message with empty `content` and an `output_config.effort` value changes the effort level for later turns. Every case sends such a message, expects a 400 error, and includes the `mid-conversation-output-config-2026-07-01` beta header unless stated otherwise.

**Case 1: header omitted.** On the Claude API with a supported model, leave out the beta header. Expect `messages.N.output_config: Extra inputs are not permitted`, and assert that `N` equals the index of the effort message. A client for the Amazon Bedrock InvokeModel API (`bedrock-runtime`) supplies the value in the body's `anthropic_beta` array instead of a header.

**Case 2: model without the feature.** Target Claude Fable 5 and expect `output_config.effort requires a model that supports per-turn effort; this model does not`. Amazon Bedrock words this differently: unsupported models, and Claude Opus 5 as well, return `Extra inputs are not permitted`.

**Case 3: thinking disabled.** Send `thinking: {"type": "disabled"}` to Claude Opus 5, then to Claude Haiku 5.5. Both reject the change with an error saying that effort cannot change when thinking is disabled.

**Case 4: thinking between tools.** Send `thinking: {"type": "between_tools"}` to Claude Sonnet 5.5 and expect the same complaint about disabled thinking.

**Recovery checks.** Repeat cases 3 and 4 twice, once with `thinking: {"type": "adaptive"}` and once with no `thinking` field. Either form allows effort to vary. C# and Go clients spell the field `Thinking`.